**Advice Column: "Is Our Support Operation Average or Excellent?"**

*A reader writes:* We let Claude route our support tickets, and my leadership wants to know whether we are merely acceptable or among the best. What separates the two?

*Reply:* Several common routing benchmarks come in pairs, with one figure to aim for and a higher bar that leading teams clear. They might be useful with or without an LLM.

Begin before routing starts. The self-service deflection rate is the percentage of would-be tickets that self-service options resolve before they reach the routing system, and a higher rate indicates effective triage at that stage. Aim for 20–30 percent; the leaders hit 40 percent or higher.

Next, see how often tickets climb to a higher tier of support. That is your escalation rate. Strive for less than 20 percent, knowing that best-in-class systems manage 10 percent or less. Lower rates often point to more accurate initial routing.

Then look at the customer's side. A first-contact resolution rate, the share of tickets resolved in the first interaction, of 70 to 75 percent is typical, while 80 percent or higher marks a top performer. For CSAT, the customer satisfaction score often gathered by post-interaction survey, aim for 90 percent or higher, and the best often record at least 95 percent.

Timing is less neatly paired. Best-in-class systems often assign tickets in under 5 minutes on average after submission, and near-instantaneous assignment is possible with an LLM. Average handling time, from start to resolution, is something many organizations try to keep below 24 hours for non-critical issues. Tell your leadership that this last benchmark varies widely by industry and complexity.